**`order_by` and `order` on the enrollments list**

`order_by` picks the field by which the Admin API sorts Claude Academy enrollments: `created_at`, which is the default, or `updated_at`. `order` picks the direction: `desc` by default, or `asc`. Like every other parameter of `GET /v1/organizations/academy/enrollments`, both are optional. This request sets both to their non-default values:

```
GET /v1/organizations/academy/enrollments?order_by=updated_at&order=asc
```